One real short email quoted verbatim, a "Never uses" list and the owner's characteristic phrases close every voice profile written for Anthropic's Small Business plugin. Above them come fields for Greeting, Sign-off, Sentences, Contractions, Exclamations (never, rare or frequent), Ask timing, Calls it and Formality. At the top, under the heading "Voice profile — <owner name>", a Built line gives the date and sources and an Updated line gives the date and what changed. This layout is the template in the plugin's `voice-profile.md`.